# Reply to a colleague: why some listed Claude models are out of reach

You asked why three models on your shortlist can't be called through the Claude API from our account, and what the alternatives cost. Prices are base rates per million tokens (MTok), input / output.

**Claude Mythos 5.2** is limited-access. Like Mythos 5.1 and Mythos 5, it is open only to organizations verified through Anthropic's verification programs, the Cyber Verification Program being one. An organization requests access by applying to whichever program covers its use case. Mythos 5.2 is priced at $8 / $40, the same as Claude Fable 5.2. The earlier Mythos 5.1, Mythos 5, Fable 5.1 and Fable 5 all cost $10 / $50.

**Claude Sonnet 4.5** is retired, with Amazon Bedrock (bedrock-runtime) as the exception. Its $3 / $15 rate matches Claude Sonnet 4.6 and Claude Sonnet 4, the latter retired except on Claude Models on Google Cloud (Google managed). Newer is cheaper in this family: Sonnet 5, 5.5 and 5.6 cost $2 / $10.

**Claude Opus 4** is retired too, apart from Claude Models on Google Cloud (Google managed). Claude Opus 4.1 remains on that platform and on Bedrock. Both cost $15 / $75, three times the $5 / $25 of Opus 4.5, 4.6, 4.7, 4.8 and Opus 5. Opus 5.5 and Opus 5.6 go lower still, at $4 / $20.

For the high-volume tagging job you mentioned, Claude Haiku 4.5 costs $1 / $5, while Claude Haiku 5.5 starts from $0.10 input and from $0.50 output. Those Haiku 5.5 figures are starting prices, so check Pricing before putting them in a forecast.